Two operations for devices, ten for locations and seven for tags: those are the counts for the Zoom Rooms Devices, Zoom Rooms Location and Zoom Rooms Tags groups of the Zoom Rooms API. A request to any of them appends its path to `https://api.zoom.us/v2`, as in this location call:

```
GET https://api.zoom.us/v2/rooms/locations
```

The inventory holding these counts is `partner-built/zoom-plugin/skills/rest-api/references/rooms.md`, part of the Zoom plugin's rest-api skill in the anthropics/knowledge-work-plugins repository.